**One good demo is not proof**

Dmitri leads a platform team. A colleague showed him a Claude prompt that wrote a neat Python function for one AWS request and asked to ship it. Dmitri wants to know what happens when the request calls for a JSON configuration or a regular expression instead.

An evaluation dataset answers that question. As the Claude Academy course "Claude with Amazon Bedrock" explains it, an evaluation dataset is a collection of input examples, called test cases. Each test case is combined with the prompt and sent to Claude. With the course's template, "Please provide a solution to the following task: {task}", each test case's description fills the `{task}` slot. Looking across the responses, Dmitri's team can see how well the prompt performs in different scenarios rather than in the one that was demonstrated.